# How to Work Through the zoom-video-sdk-macos Reference Files

The `zoom-video-sdk-macos` skill is intended for building custom macOS video sessions with the Zoom Video SDK, in native desktop apps that involve native UI control, tokenized join, and desktop-oriented media/device workflows. It belongs to the partner-built Zoom plugin for Claude, which is kept in Anthropic's knowledge-work-plugins GitHub repository. The skill's `SKILL.md` file sets out a numbered list titled "Start Here", and the steps below follow that order.

1. Begin with `macos.md`, the first file on the list.
2. Read `concepts/lifecycle-workflow.md`, the first of two concept files.
3. Continue with the second concept file, `concepts/architecture.md`.
4. Study the example in `examples/session-join-pattern.md`.
5. Move on to `scenarios/high-level-scenarios.md`.
6. Open `references/macos-reference-map.md`, which starts a run of three reference files.
7. Read `references/environment-variables.md` next.
8. Finish the references with `references/versioning-and-compatibility.md`.
9. End with `troubleshooting/common-issues.md`, the last file in the sequence.

One more file sits outside this numbered order. `RUNBOOK.md` is linked under a separate "Operations" heading, and the skill presents it as a checklist for preflight and debugging that takes 5 minutes. A developer with a misbehaving macOS video app therefore has two files to consult within the skill: the common-issues file at step nine and the runbook.

For material beyond the plugin's own files, the skill lists Zoom's documentation at https://developers.zoom.us/docs/video-sdk/macos/ and the API reference at https://marketplacefront.zoom.us/sdk/custom/macos/annotated.html. It also points to a broader guide, the `SKILL.md` file one directory up at `../SKILL.md`.